**Q: We paste each user's uploaded notes into the system prompt. Our end customer holds their own bucket for Enterprise Frontier Safeguards on Amazon Bedrock. I assumed their transcripts show the full request, including our prompt. Do they?**

They don't. When the end customer holds the Enterprise Frontier Safeguards (EFS) bucket and key, the transcripts they receive omit your platform's system prompt and tool definitions.

That makes your current design a problem. The customer reviews Safety Cases in this arrangement, and anything inside the system prompt is invisible to their reviewers, including those uploaded notes. Keep content from the customer's users out of the system prompt, so that it isn't dropped along with your instructions when the transcript reaches the customer.